**`events.list()` on my Claude Managed Agents session shows a `user.tool_confirmation` for a custom tool call. Safe to treat it as approved and run it?**

Two checks come first. A confirmation in `events.list()` counts only if it has a `processed_at`, so one without that field isn't an approval you can act on.

Next, make sure that the call is still open. A call can close before your client runs it, for example through an interrupt during approval, and such a call should be skipped. The history shows a closed call in one of two ways: it has a result that your client didn't send, or its thread has ended. When your `allow` has a `processed_at` and neither sign is present, run the tool and send its `user.custom_tool_result`.